**One hash over the whole nightly dump from the Compliance API should cover provenance, right?**

A single hash of the dump falls short of the recommended chain-of-custody practice for Anthropic's Compliance API, which is to hash each exported record individually. Store that per-record content hash with three pieces of provenance metadata: the endpoint the record came from, the query parameters you sent, and the timestamp of the run. For an Activity Feed record, the endpoint is `/v1/compliance/activities`, and the parameters might be `limit=5000` plus the `before_id` cursor used for that request. The same four items apply to anything else you export, including chats, files, projects, and session transcripts. Together they record what each item contained and how and when it was retrieved.